Finding services automatically, searching them in one place, enforcing policies on them, and tracking their traffic, cost and performance are four jobs that a Claude marketplace plugin listing assigns to four named features. In that order, the features are called Scan, Discover, Govern and Monitor. The listing presents them as the key features of the MuleSoft MCP server, a Model Context Protocol server offered under the MuleSoft name.